**Briefing: where the Zoom Windows Meeting SDK tree runs deep**

Most controllers under `IMeetingService` in the Zoom Windows Meeting SDK are leaves, meaning that nothing lies beneath them. The singleton hierarchy guide in the partner-built Zoom plugin, published in Anthropic's knowledge-work-plugins repository, shows five Level 2 controllers there that continue to Level 3.

**Breakout rooms.** `IMeetingBOController` has five helpers: `IBOCreator`, `IBOAdmin`, `IBOAssistant`, `IBOAttendee` and `IBOData`. Rooms are created by moving from `IMeetingService` through `IMeetingBOController` to `IBOCreator`.

**Video.** The cross-platform `IMeetingVideoController` has three leaf helpers. They are `IMeetingCameraHelper` and two Windows-only ones, `ISetVideoOrderHelper` and `ICameraController`.

**AI Companion.** `IMeetingAICompanionController` also has three. `IMeetingAICompanionSmartSummaryHelper` and `IMeetingAICompanionQueryHelper` are ordinary leaves, and `IMeetingSmartSummaryHelper` is marked deprecated.

**Annotation and immersive.** Two Windows-only controllers have a single child each. `IAnnotationController` leads to `ICustomizedAnnotationController`, which is for Custom UI, and `ICustomImmersiveController` leads to `ICustomImmersivePreLayoutHelper`.

**Maximum depth.** The tree stops at Level 4, and just two interfaces sit there. One extends the breakout room branch: `IBatchCreateBOHelper` lies under `IBOCreator`, the only breakout room helper with a child. The other is outside the meeting service altogether. `IBatchRequestContactHelper` is reached from `IAuthService` by way of `INotificationServiceHelper` and `IPresenceHelper`.